The Task 5 (Report Assembly) reference of the initiating-coverage skill, part of the equity-research plugin in Anthropic's anthropics/financial-services GitHub repository, marks "Lead with Numbers" as a critical writing rule. Sentences in the equity research report are meant to open with a quantified metric. Its illustrative correct examples include "Revenue increased 150% YoY to $250M in Q4 2024, driven by..." and "EBITDA margin expanded 500bps to 30% vs. 25% in FY2023". It labels "The company saw strong revenue growth this quarter..." as incorrect. YoY means year over year, and bps means basis points.